The log of a PHP grant-writing helper shows three entries for what the developer thought was one Claude call, and none of them were caught by the `try` block placed around `$next`. Both observations follow from how middleware (code run around each HTTP request) works in the Anthropic PHP SDK.

Middleware sits inside the SDK's retry loop and runs once per HTTP attempt, so a retried request passes through it again. By default the SDK retries certain errors up to two times, which makes three attempts in all. As for the `try` block, `$next` returns a response for every HTTP status, errors included. The SDK throws its typed exceptions only after the whole chain has returned. The middleware should therefore look at the returned response, where it can inspect a 4xx or 5xx result or replace it with another.